**Q: Can I launch the Claude Managed Agents reference custom tool loop in the background and leave it waiting until a user types their next message?**

No, it isn't an idle listener. The Python reference loop, the `async` client that answers custom tool calls and survives reconnects, starts by reading the session's event history. If the last turn recorded there is already over, the loop ends immediately.

Picture a session whose previous turn finished an hour ago. Start the loop now, before anything new is sent, and it finds a completed turn and returns without handling a single call. Send the `user.message` through `sessions.events.send` first, then start the loop, so the history it reads doesn't end on a finished turn. Note that the simple streaming loop uses the reverse order: stream first, message second.